Halfway through drafting a grant proposal in Claude, Amina sends a message and gets an error saying the model isn't available, along with a prompt to switch. Her nonprofit is on the Claude Enterprise plan, and an administrator happened to be disabling that model in Organization settings > Models at that moment.

This is how model access changes reach conversations already underway. A message sent while the change is being made gets the error and the prompt to switch. An open conversation or session that was using the disabled model falls back to the member's default model the next time the member opens it.

Lowering an effort cap, the maximum computation per response on a model, works differently. If Amina had a higher level selected when the administrator lowered the cap, her next message on that model would use the new maximum.